**The Resolves to line in the Claude Console**

**Resolves to** displays the exact URL that results when you attach an MCP tunnel (research preview) to an agent in Claude Managed Agents. After you select the tunnel in the Console, you fill in two values. **Subdomain** is the one that your proxy, the routing component running in your network, routes to a particular Model Context Protocol (MCP) server. **Path** is whatever that upstream server expects.